Environment networking in Claude Managed Agents (beta) decides which hosts the sandbox may contact and does not distinguish between operations. An allowed host can receive uploads from the sandbox, such as `git push` or package publishing. A prompt injection, meaning instructions planted in content the agent reads, could use any host within the sandbox's reach to copy files out. For an agent that keeps the `bash` tool, set that tool's permission policy as well.